A finance lead at a marketing agency notices that a copywriter who has invoiced as a freelancer for two years now works full weeks from a company desk. He wants to know whether the firm got it wrong and how to fix it. The `worker-classification` skill in the employment-legal plugin of Anthropic's claude-for-legal repository is the wrong tool for both questions.

It is prospective only, meaning it examines a proposed engagement before the work begins. Among the things it states it does not do are analyzing an existing relationship retroactively and advising on remediation when misclassification has already occurred. Its instruction for existing relationships is to consult counsel. The finance lead could still use `/employment-legal:worker-classification` for the next copywriter the agency plans to bring on, before that engagement starts.